A monitoring script for cron-scheduled agents in the Claude Managed Agents beta has two cases to handle for every trigger attempt. In one, a session was created, and the script can read its ID from `session_id`. In the other, the attempt failed, and `error.type` says how, for instance `agent_archived_error`, `environment_archived_error`, `vault_not_found_error` or `session_rate_limited_error`. Other error types are possible, so the script should not assume only those. Either outcome is found on the attempt's `deployment_run` record, whose ID starts with `drun_`.